Suppose a Claude Desktop user on a Team or Enterprise plan installed a desktop extension from a file, saw it turned off, and an Owner then uploaded that identical file as a custom extension. The user's original copy remains off. To use the extension again, the user installs the permitted copy from the in-app registry. This is how the desktop extension allowlist treats file installs, since only registry installs turn back on automatically.